Writing to the prompt cache comes before reading from it, so the request that opens a Claude Messages API conversation normally reports `cache_read_input_tokens` of zero. That request has no predecessor either, which means a comparison of consecutive requests has nothing to work with. Both results are expected and need no investigation. In cache diagnostics, this opening request is the one sent with `previous_message_id: null`, and its response always has `diagnostics` equal to `null`.